**Choosing a course when preparing to deploy Claude at a nonprofit**

An admin who needs change management templates that can be customized will find them in the course "Driving adoption at your organization." If the organization is on an Enterprise plan and the admin wants to work through the five decisions that shape a rollout, the matching course is "Deploying Claude Enterprise with confidence." Each one supports the Foundation phase at the start of a Claude for nonprofits rollout.